`/legal-clinic:build-guide` is a skill in the legal-clinic plugin (anthropics/claude-for-legal repository) that helps a law school clinic's supervising attorney write a guide for one practice area. In its intake step, Claude is told to show the supervisor the generic intake defaults for that area, which are the same defaults the plugin's `client-intake` skill uses. Claude then captures questions to add, questions to remove, questions to rephrase, a list of red flags, and good-fit criteria, meaning what makes a case one the clinic takes as opposed to one it refers out.